Missing file or batch activity in AWS CloudTrail for Claude Platform on AWS usually points to the event classification. Those operations need logging that you configure explicitly and that incurs additional CloudTrail charges. The same holds for inference, skills, models, user profiles, usage and cost reports, and Claude Managed Agents operations apart from vaults and webhooks. All of them are classified as Data events, so data event logging is the setting to configure.